**Where does /subpoena-triage save its output?**

The subpoena-triage skill, part of the litigation-legal plugin in Anthropic's claude-for-legal repository, writes its triage memo in Step 8 of its workflow. The file goes here:

```
~/.claude/plugins/config/claude-for-legal/litigation-legal/inbound/[slug]/triage.md
```

The `[slug]` is the short identifier for that subpoena, so each one gets its own folder under `inbound`. At the top of the memo is a work-product header. Its wording is not fixed in the skill: it comes from the `## Outputs` part of the plugin config, and it differs according to the user's role, which the config records under `## Who's using this`.